**Response fields `data`, `has_more` and `next_page`**

`data`, `has_more` and `next_page` are the three fields of the object that the Claude API's List Compliance Role Permissions endpoint returns. `data` is an array of objects, each describing a permission. `has_more` is a boolean. `next_page` is either a string or null. The example 200 response includes all three:

```json
{
  "data": [
    {
      "action": "claude_code",
      "resource_id": "a1b2c3d4-e5f6-4789-a012-3456789abcde",
      "resource_type": "organization"
    }
  ],
  "has_more": true,
  "next_page": "cGFnZV90b2tlbl9leGFtcGxlXzE3MzQ1Njc4OTA="
}
```